At a marketing-automation company, several teams create their own Claude workspaces. An administrator keeps a checklist reminding them to pick the company's Amazon S3 bucket each time, and she checks new workspaces by hand to catch the ones that missed it.

A policy for new workspaces can state the rule for her. An organization can use one to require customer-owned storage for every new workspace that keeps Sealed Safety Data. Customer-owned storage is part of Enterprise Frontier Safeguards (EFS), which is in beta, and it keeps that data in a bucket in your own cloud account.

Teams that provision through the Admin API can supply the bucket at creation. They send `inference_data_privacy` settings in a Create Workspace request, with `safeguards_storage` set to type `external` and the bucket's ID in `external_storage_id`. The attach doesn't take effect right away, even for a newly created workspace.